# How to get the Zoom Cobrowse SDK loading on your site

The Zoom Cobrowse SDK lets a support agent view a customer's web page in real time. These steps follow the `zoom-cobrowse-sdk` skill in the partner-built Zoom plugin, kept in the anthropics/knowledge-work-plugins repository.

**1. Pick a distribution method.** CDN delivery fits most use cases: the agent works in a Zoom-hosted iframe and the session PIN is created automatically. Choose npm when you want a custom agent UI with full control. An npm integration must run in BYOP (Bring Your Own PIN) mode.

**2. Use the right credential.** The SDK Key appears in the CDN URL and in the `app_key` claim of the JWT, the signed token used to start or join a session (`app_key: "SDK_KEY"`). The API Key serves optional REST API calls and has no place in the JWT. The skill flags putting the API Key into `app_key` as a common mistake.

**3. Serve the page securely.** The SDK does not load on HTTP sites, so production needs HTTPS. While developing, test over local HTTP on a loopback host, or, if required, run a local HTTPS endpoint with a trusted or self-signed certificate.

**4. Cover cross-origin iframes.** Same-origin iframes need nothing extra. Co-browsing fails in cross-origin iframes until you inject the loader snippet into each one. It defines the global `ZoomCobrowseSDK` and takes the SDK Key from step 2:

```html
<script>
const ZOOM_SDK_KEY = "YOUR_SDK_KEY_HERE";

(function(r,a,b,f,c,d){r[f]=r[f]||{init:function(){r.ZoomCobrowseSDKInitArgs=arguments}};
var fragment=a.createDocumentFragment();function loadJs(url) {c=a.createElement(b);d=a.getElementsByTagName(b)[0];c.async=false;c.src=url;fragment.appendChild(c);};
loadJs('https://us01-zcb.zoom.us/static/resource/sdk/${ZOOM_SDK_KEY}/js');d.parentNode.insertBefore(fragment,d);})(window,document,'script','ZoomCobrowseSDK');
</script>
```